An engineering manager wants to see exactly which operations Claude could call when looking into her projects, meetings and results, before she adds anything.

The listing for the Find Your Great connector on the Claude marketplace names tools, the operations through which Claude reads a person's Find Your Great work record. Those concerning work activity and impact include:

```
list_activities
get_activity_detail
get_project_detail
get_decision_detail
get_meeting_detail
get_meeting_feedback
get_episode_detail
get_feature_detail
get_impact_summary
get_impact_stats
get_impact_model
get_impact_feed_detail
get_what_you_do_summary
```

One name begins with `list_` and the other twelve begin with `get_`. The listing says the connector has 44 tools in total and that all of them are read-only, so these thirteen are only part of the set. They read activity captured by her connected work integrations, of which she needs at least one, along with a Find Your Great account.